**Exhibits, adjournment time, outside counsel: are those on the board-minutes review checklist?**

All three are there. In Anthropic's corporate-legal plugin (repository anthropics/claude-for-legal), the board-minutes skill tells Claude to add a checklist after the draft for verification before the minutes are circulated. It includes these lines:

```
□ Exhibits numbered and referenced correctly
□ Time of adjournment to fill in
□ Outside counsel reviewed? (If required by your process)
```

The reviewer checks that exhibits are numbered and referenced correctly and supplies the time at which the meeting adjourned. The outside counsel item is conditional: it applies only if your company's process requires outside counsel to review the minutes.